Which language should a public library's catalog kiosk use? The backend is Java today, a Go rewrite is under discussion, and answers stream from Claude Haiku 5.5. Patrons sometimes see a declined question end with no second attempt, although a backup model is configured.

The backup is client-side fallback, beta SDK middleware for the Messages API that retries refused requests on other models. Refusals on Claude Haiku 5.5 come with no credit token, which limits retries in a stream by SDK language:

| SDK | Claude Haiku 5.5 refusal in a stream |
| --- | --- |
| TypeScript, C#, Java, Ruby | Never retried |
| Python, Go, PHP | Retried only before any output |

The Java behavior is expected. Go would retry refusals that arrive before output starts, but none that arrive later. In either language, the kiosk still checks the stop reason after streaming.